Before approving a new tool for the finance team, an IT administrator named Devraj asks two questions. How does an AI model actually talk to the team's analytics application, and what release stage is that connection in?

For the Zoho Analytics plugin in the Claude marketplace, the listing answers both. The component involved is the Zoho Analytics MCP Server, and it implements the Model Context Protocol (MCP). The listing describes MCP as "a standardized interface that enables AI models to interact seamlessly with applications." In this case the application is Zoho Analytics, so the server follows a standardized interface to let AI models work with it.

On the second question, the listing labels the server as Beta, writing its name as "Zoho Analytics MCP Server (Beta)." Devraj records both points in his review: the protocol is MCP, and the status is Beta.